**Decision guide: changing the tool set during a tool runner run (Anthropic Ruby SDK)**

The beta tool runner (`client.beta.messages.tool_runner`) loops over Claude's tool calls for you. If the available tools have to change partway through, the route depends on how the runner was created.

*Start from the default.* Unless told otherwise, the runner holds its conversation in a message thread. In that mode `system_` and `tools` are fixed for the run. Passing `thread: false` lifts that restriction and makes every request carry the whole history.

*Option 1: edit `#params`.* This method returns the runner's current parameters. Reading them shows which request produced the response in hand, and modifying them shapes the next request, as in `runner.params.update(max_tokens: 9999)`. For `tools:` in particular, the edit works only with `thread: false`, and it misses the prompt cache for everything sent so far. On a message thread, the same edit makes the runner raise `Anthropic::Errors::Error`.

*Option 2: `#add_tools` and `#remove_tools`.* Under the `inline-tools-2026-09-15` beta, a tool change travels as a message, and these two methods send it for you while `tools:` stays exactly as first passed. Choose this route to avoid the cache miss that an edit to `tools:` causes. The runner will not enable the beta itself, so include `betas: ["inline-tools-2026-09-15"]` when creating it.

*Option 3: your own blocks.* You can append `tool_addition` and `tool_removal` blocks to the conversation yourself. For any one tool, pick either these blocks or the methods from option 2, never both.

| Route | Condition | Warning |
|---|---|---|
| `tools:` via `#params` | `thread: false` | Misses the prompt cache |
| `#add_tools` / `#remove_tools` | `inline-tools-2026-09-15` beta | You pass the beta yourself |
| Hand-appended blocks | Tool not managed by the methods | Do not mix the two for one tool |